A configuration made for the old cookbook version of the road trip planner does not match what the app expects after its move to anthropics/claude-quickstarts. Names beginning with `ROADTRIP_PLANNER_` belong to the earlier version of this Claude Managed Agents example, as does the file `.env.local`. The current app names its resource IDs `CLAUDE_*`, for example `CLAUDE_VAULT_ID` and `CLAUDE_AGENT_ID`, and it reads its configuration from `.env`.